Copying an old prompt caching snippet into a TypeScript project that calls the Claude API can produce a failing request, and upgrading the SDK under existing code can do the same. Send the request through the regular method instead:

```typescript
client.messages.create(/* ... */);
```

The outdated line it replaces is `client.beta.promptCaching.messages.create(/* ... */)`, whose typical symptom is the message `TypeError: Cannot read properties of undefined (reading 'messages')`.